A maintainer of a large open-source project is skeptical of AI bug reports. He has little time, and before taking them seriously he wants a concrete result from a mature, heavily used codebase, with numbers attached.

Anthropic's article "Partnering with Mozilla to improve Firefox's security," dated March 6, 2026, gives those numbers. According to Anthropic, Claude Opus 4.6 found 22 vulnerabilities in Firefox over two weeks. Of those 22, 14 were rated high-severity.

The reports also came with material a maintainer can act on. Anthropic said the findings included proofs-of-concept, which demonstrate a flaw, and candidate patches for Mozilla, which propose a fix. For the skeptical maintainer, the result to weigh is specific: one named model, Claude Opus 4.6, working on Firefox in a partnership with Mozilla, produced 22 findings in two weeks, most of them high-severity.